The `/pre-meeting` skill of Claude for Financial Advisors researches up to three topics per run, without asking. A topic is a market, economic, sector, portfolio-construction or planning subject the meeting will turn on. Topics the advisor named go first. Any remaining slots go to topics that meeting notes, CRM notes or correspondence name, never ones worked out from a figure. A topic past the three is offered in the close, and a yes dispatches it and folds the entry into the file already written. With no topic, the research platform is not read.